**Q: New to Atlas here. In the Claude Managed Agents fraud-review cookbook, what gets the database ready before the agent starts searching it?**

That work is done by `tools.py`, in the `managed_agents/mongodb_on_cma` package of Anthropic's claude-cookbooks repository. The module handles MongoDB Atlas setup for the "Fraud Review Agent with MongoDB Atlas and Claude Managed Agents" notebook. It seeds the collection and creates both the vector index and the Atlas Search index. It also waits until those indexes are queryable and synced, and it runs a preflight. Despite the filename, the agent's custom-tool handlers are not in `tools.py`; they are defined inline in the notebook.